**What does the EFS application want to know about our cloud accounts and our product?**

The Enterprise Frontier Safeguards (EFS, in beta) application in Anthropic's Verification Portal asks about both.

Your cloud admins should collect IDs for your other Claude organizations and for the AWS accounts, Google Cloud projects, and Azure subscriptions that use Claude. For Google Cloud, provide project numbers.

Your product team should supply three things: whether anyone outside the company uses a product that you built on Claude, whether those people can prompt the model, and a link to the product with a short description.